**Negative `ttlMs` values under SEP-2549**

`ttlMs`, the freshness period in milliseconds that Model Context Protocol (MCP) servers attach to list and read results, MUST be >= 0. SEP-2549 (created 2026-04-09, status Final) also covers the case where the field is present but holds a negative integer: the client SHOULD ignore the value and behave as if it were 0. A `ttlMs` of 0 marks the result as immediately stale, so the client MAY re-fetch every time it needs the result. Because the proposal records the design as accepted, the current MCP specification is the authority on later changes.